Metadata export remains open to HIPAA organizations that want Claude API spans in their observability platform. This shouldn't be read as HIPAA eligibility for the feature. Claude Platform's OpenTelemetry API tracing, which emits a span for each model request and each tool use that the API runs, is not HIPAA eligible.